**Q: I sometimes take control of Claude Duet's browser and type in a card number myself. Anything I should be careful about?**

Finish or clear the form before you let go. Claude Duet's browser is designed to hide sensitive fields for passwords and card numbers from Claude, but websites are built differently and it may not recognize every one. After you hand back control, Claude can see what is left on the page.

Anthropic offers two tips. Click "submit" or clear sensitive details before you hand back control or step away. For passwords, use Claude Duet's sign-in form when it appears; Anthropic calls it the best way to enter a password because it's designed to keep credentials concealed.